**Where does the `auto` permission policy go on a Managed Agents toolset in PHP? Do I hand it a string like 'auto'?**

No string is involved. The policy is an object, `BetaManagedAgentsAutoPolicy::with()`, called with empty parentheses. It nests inside the toolset's default config:

```php
use Anthropic\Beta\Agents\BetaManagedAgentsAgentToolset20260401Params;
use Anthropic\Beta\Agents\BetaManagedAgentsAgentToolsetDefaultConfigParams;
use Anthropic\Beta\Agents\BetaManagedAgentsAutoPolicy;

$toolset = BetaManagedAgentsAgentToolset20260401Params::with(
    defaultConfig: BetaManagedAgentsAgentToolsetDefaultConfigParams::with(
        permissionPolicy: BetaManagedAgentsAutoPolicy::with(),
    ),
);
```

Add `$toolset` to `tools:` when creating the agent with `$client->beta->agents->create()`. Under `auto`, a tool call can pause for your approval, so your event loop has to answer paused calls. The code assumes Claude PHP SDK 1.0.0 or later, because earlier versions require a `type:` argument on most `::with()` calls.